**Q: I've been removing my Zoom SDK listeners when the component unmounts. Is that what I should be doing, and is there anything else for teardown or upgrades?**

That matches the advice in the Zoom plugin's Meeting SDK Web Client View 5-Minute Preflight Runbook, from Anthropic's knowledge-work-plugins repository, which says to remove listeners and subscriptions during component or app teardown. It adds two more items under cleanup and upgrade posture. One is to leave the meeting and release SDK resources cleanly. The other concerns releases: re-check the quarterly version enforcement windows before you ship release updates to a Meeting SDK Web Client View app.